Halfway through a long refactoring session in Claude Code, Mei-Ling pauses. Her team uses the Diversion plugin to tie Claude Code conversations to commits, and she wants to see where the plugin stands for the session she is in right now before she keeps going.

The plugin provides a command for exactly that check:

```
/checkpoint-status
```

Running `/checkpoint-status` shows the Diversion plugin's checkpoint state for the current session. Its scope is the session in progress. For questions about the conversations behind past commits, files or features, the same plugin has a separate command, `/ask`. Mei-Ling types `/checkpoint-status` when she wants the state of her present session.